`scope_reasoning` is a required field in the `ncr-writeup` skill of Anthropic's Claude for Manufacturing plugin. It shows how the suspect quantity was reached. The field is required because a run-wide cause and a single-part cause point at completely different root causes, and the number alone does not say which was assumed. The skill's reference gives this example: "All 480 parts on WO-88201 were machined from LOT-77219 on one setup with no intervening tool change, so the whole lot is suspect until sampled. The 3 found were a first-article recheck, not a full inspection."